**Comparison: standard flat columns for three laboratory techniques**

When the instrument-data-to-allotrope skill in Anthropic's Bio-Research plugin flattens ASM, a hierarchical JSON format for instrument data, into CSV, its flattening guide gives a standard column set per technique. Three of those sets are compared here. All three end with the same metadata columns: `analyst`, `measurement_datetime` and `instrument_serial_number`. The columns that come before them differ.

| Technique | Columns before the shared three |
|---|---|
| Cell counting | `sample_id`, `viable_cell_density`, `viable_cell_density_unit`, `total_cell_count`, `viability_percent`, `average_cell_diameter`, `average_cell_diameter_unit` |
| Spectrophotometry | `sample_id`, `wavelength_nm`, `absorbance`, `pathlength_cm`, `concentration`, `concentration_unit`, `a260_a280_ratio`, `a260_a230_ratio` |
| Plate reader / ELISA | `plate_id`, `well_position`, `sample_type`, `sample_id`, `absorbance`, `absorbance_unit`, `concentration`, `concentration_unit`, `dilution_factor`, `cv_percent` |

Cell counting and spectrophotometry both open with `sample_id`, while the plate reader / ELISA set opens with `plate_id` and `well_position` and places `sample_id` fourth, after `sample_type`. Spectrophotometry and plate reader data share `absorbance`, `concentration` and `concentration_unit`, but only the plate reader set has an `absorbance_unit` column. The two ratio columns, `a260_a280_ratio` and `a260_a230_ratio`, belong to spectrophotometry alone among these three, and `dilution_factor` and `cv_percent` appear only for plate reader / ELISA data.

The names follow the guide's convention of snake_case with descriptive suffixes. A hyphenated ASM field is written with underscores, so `viable-cell-density` turns into `viable_cell_density`. A `.unit` field takes the suffix `_unit`, as in `average_cell_diameter_unit`. A `.value` field takes `_value`, or no suffix if the meaning is obvious.